**In-app Entra ID sign-in: the data Claude Code sends to Microsoft**

In-app Entra ID sign-in, in Claude Code 2.1.345 and later under an Enterprise Admin Console connection, exchanges data with Microsoft at `login.microsoftonline.com`. Claude Code sends the organization's **Entra ID tenant ID** and **Entra ID client ID**. It also sends the sign-in's authorization code or device code, and its refresh token. In return, Claude Code receives an access token for Azure AI services.